A recruiting platform's verifier retries every failed request the same way, including ones that fail because of the key itself. Error handling for the Access Transparency transparency log (beta) should branch on status.

A `401` says the key is invalid, deactivated or expired, and a `403` says it lacks the required scope; both point to the key. A `503` means the log is temporarily unavailable, so retry with backoff. A `429` means rate limited: honor `retry-after`, and note that these endpoints share the Compliance API's rate limit for each parent organization.

One parser covers all the error bodies. Every transparency log endpoint, even those that normally return text or binary data, reports errors in the standard Compliance API JSON error envelope.